# Code review: a `runc` RuntimeClass for self-hosted Claude Managed Agents

A pull request adds a Kubernetes RuntimeClass so that self-hosted Claude Managed Agents sandboxes, the pods that execute agents' commands, run under the standard `runc` container runtime. The author notes that the cluster's nodes support neither gVisor nor Kata. The proposed `runc.yaml` reads:

```yaml
apiVersion: node.k8s.io/v1
kind: RuntimeClass
metadata:
  name: runc
handler: runc
```

**Reviewer: changes requested.**

The `apiVersion`, `kind`, name and handler are right, but the `scheduling` block is missing. A RuntimeClass chooses the nodes for sandbox pods as well as their runtime. With no `scheduling` block, sandboxes can be placed alongside the rest of our workloads.

That placement is risky under `runc`, since agent commands share the kernel of whichever node they run on. An agent that hits a kernel flaw could take over that node and each pod on it.

Please replace the file with the full definition:

```yaml
apiVersion: node.k8s.io/v1
kind: RuntimeClass
metadata:
  name: runc
handler: runc
scheduling:
  nodeSelector:
    cma.anthropic.com/sandbox-node: "true"
  tolerations:
    - key: cma.anthropic.com/sandbox-node
      operator: Equal
      value: "true"
      effect: NoSchedule
```

The selector and toleration correspond to settings on the nodes themselves. Every sandbox node needs the label `cma.anthropic.com/sandbox-node=true`, which the `nodeSelector` matches. It also needs the taint `cma.anthropic.com/sandbox-node=true:NoSchedule`, which holds other pods off and which the toleration matches. Those nodes are for sandboxes only, so please confirm that no other workloads run on them.

Once the nodes are labeled and tainted, apply the class with `kubectl apply -f runc.yaml`.